**Why some notifications never reach a Claude Agent SDK hook**

A correctly registered `Notification` hook can stay silent for certain notification types in a Python or TypeScript Claude Agent SDK application. The reason is where those notifications originate: Claude Code produces them from its interactive UI, which is absent from SDK sessions. Code that forwards notifications to Slack or another service therefore shouldn't wait for them. Types in this group include `auth_success`, `elicitation_dialog` and `idle_prompt`.